**Keeping Slack from notifying Anthropic about sign-ins**

To prevent Slack from telling Anthropic about revoked sign-ins or app removals, an administrator of Claude Desktop on third-party (3P) puts the client ID of the organization's own Slack app into the connector's entry. Timing matters: the ID has to be in place before users sign in. The notices, which identify both the workspace and the user, are sent when users authenticate through Anthropic's Slack app, which is also what happens with Slack's own plugin for Claude.